Some organizations can set up HIPAA-ready access to the Claude API on their own, and others go through their Anthropic account team. The self-service route, in the Claude Console, is for eligible organizations that accept Anthropic's standard Business Associate Agreement (BAA). The account team route is for those that require a negotiated BAA. One condition rules out both: when Anthropic has on record that an organization doesn't process protected health information (PHI), that organization can't turn on HIPAA readiness by either method.